A data journalist on a Pro plan has built up days of background in a Claude Cowork task and wants to continue on his own machine without retyping it all. New Cowork tasks on Pro, Max, and Ultra plans have run in the cloud since October 6, 2026, so the local option is Claude Code in the desktop app, which runs on his computer and keeps folders and history there. The task moves in three steps:

1. Open the task and select "Download task data."
2. Unzip the download and open the folder in Claude Code.
3. Run this command to pick up with the task's context:

```
/port-task-data
```

If he also wants a copy of everything from Cowork, he selects "Export your Cowork data" on the card on the desktop home.